**Q: New to this. What kinds of MCP servers can I hook up to an agent built with the TypeScript Agent SDK?**

Four kinds. The type that describes an MCP (Model Context Protocol) server's configuration is `McpServerConfig`, a union:

```typescript
type McpServerConfig =
  | McpStdioServerConfig
  | McpSSEServerConfig
  | McpHttpServerConfig
  | McpSdkServerConfigWithInstance;
```

Each member has its own `type` value. `McpStdioServerConfig` uses `"stdio"` and is built around a `command`. `McpSSEServerConfig` uses `"sse"` and `McpHttpServerConfig` uses `"http"`, and both take a `url`. `McpSdkServerConfigWithInstance` uses `"sdk"` and describes an in-process server, which you get from `createSdkMcpServer()`. The `type` field is optional for stdio configs only, and the other three require it.